**Q: I went a bit overboard with hookify, set most of my rules to `event: all`, and now the hooks feel sluggish. How do I speed things up?**

For a hook that seems slow, the README of Anthropic's hookify plugin gives three pieces of advice. Keep patterns simple and avoid complex regex. Use specific event types such as `bash` or `file` instead of `all`. Limit the number of active rules.

The event type is the `event` setting in a rule's frontmatter. The value `all` triggers on all events, while `bash` triggers on Bash tool commands and `file` triggers on the Edit, Write and MultiEdit tools. To cut the number of active rules, set `enabled: false` in the rules you can spare or toggle them with `/hookify:configure`.